# Questions and answers: reading tool-enabled MCP sampling messages

**Should a new Model Context Protocol (MCP) server use sampling with tools?**
No. Sampling, the feature through which a server requests LLM generations via the client, is deprecated as of protocol version `2026-07-28`, and new implementations SHOULD NOT adopt it. The message shapes below matter for existing implementations.

**What makes a sampling request tool-enabled?**
Its `params` contain a `tools` array. A typical `sampling/createMessage` request of this kind has a user message such as "What's the weather like in Paris and London?", a `get_weather` definition in `tools`, `"toolChoice": {"mode": "auto"}` and `"maxTokens": 1000`.

**Is `toolChoice` required?**
It is optional. When present, it is an object with a `mode` field.

**Can any client receive such a request?**
Only a client that has declared the `sampling.tools` capability can. Servers MUST NOT send tool-enabled requests to other clients.

**What does the client return when the LLM wants a tool?**
The result names the model, has the assistant role, and holds an array of `tool_use` blocks:

```json
{
  "role": "assistant",
  "content": [
    { "type": "tool_use", "id": "call_abc123", "name": "get_weather", "input": { "city": "Paris" } }
  ],
  "model": "claude-3-sonnet-20240307",
  "stopReason": "toolUse"
}
```

In each block, `name` identifies the tool, `input` holds its arguments, and `id` labels that particular call.

**How does a final answer differ?**
Its `stopReason` is `"endTurn"` rather than `"toolUse"`, and its `content` is text. The server processes that response and may continue the conversation afterward.